The BioRender connector helps Claude support grant proposal figures. A researcher describes the research or experimental design and gets relevant template and icon suggestions for creating clear figures for reviewers. One example request concerns CAR T cell therapy targeting solid tumors and asks for two panels: T cells engineered with chimeric antigen receptors, and CAR T cells mediating cancer cell death. The researcher asks Claude to find templates showing the receptors and CAR T cells trafficking and targeting cancer cells.